**I've used the fillable-field part of the research-agent PDF skill, where `rect` is [left, bottom, right, top]. I assume the boxes in `fields.json` use the same order?**

They don't. For non-fillable forms, FORMS.md in the research-agent PDF skill (anthropics/claude-agent-sdk-demos) writes the bounding boxes in `fields.json` as [left, top, right, bottom]. It also says that the box for a label and the box for its text entry should not overlap. The last-name example shows both rules:

```
"label_bounding_box": [30, 125, 95, 142],
"entry_bounding_box": [100, 125, 280, 142],
```

Here the label's right edge is at 95 and the entry area's left edge is at 100, so the two rectangles sit side by side without touching.